**Museum tour scripts that stop before the last gallery**

Audio-tour scripts for a museum app are drafted through the Claude API. In tests, the large exhibitions fail because the final rooms are missing, and the team assumes the model chose to wrap up early.

Truncation is easy to misread that way, so compare sizes first. Measure the longest prompt in the test set and the longest plausible correct answer against the configured context window and `max_tokens`, the cap on response length. If either comes up short, the eval's own limits are clipping cases.

Any clipped answer must surface as `status: truncated` on its row in `results.jsonl`, not as a wrong answer. The eval counts and shows these rows, so the team knows how many scripts were cut off, but it does not average them in as wrong.